Someone auditing calls to the Messages, Message batches, Models, Files or Skills routes of Claude Models on Google Cloud (Anthropic managed) needs to know which audit log type those routes carry. They follow the general rule for the `claude.googleapis.com` service, which assigns one type to any route not documented otherwise. That type is Data Access. The service's only other audit log type is Admin Activity.